**Reasoning and progress notes both arrive as `thinking` blocks. Won't I expose Claude's reasoning if I print them? How do I tell the two apart?**

With `thinking.display` set to `"updates"` on the Messages API, the presence of text tells them apart. That value fills in the blocks holding progress updates (the short notes that supported models such as Claude Opus 5.5 write between tool calls) and leaves the reasoning blocks empty. Any thinking block with text is fine to show as a status line, and the reasoning stays hidden. In Python:

```python
for block in response.content:
    if block.type == "thinking" and block.thinking:
        print(f"Update: {block.thinking}")
```

The setting is in beta, so send the `thinking-display-updates-2026-08-18` beta with each request.